Diners scan a table code, name their dish, and get a wine suggestion. The developer of this pairing widget has adopted Claude Sonnet 5.6 and spends an afternoon hunting for a switch that stops the model from reasoning before it replies. Failing that, he hopes to cap the reasoning at a fixed token count.

There is no off switch to find. Claude Sonnet 5.6 uses adaptive thinking, in which the model decides how much to think, and on this model it is always on. The fixed cap he remembers is extended thinking, the manual `budget_tokens` mode of earlier models.

His control over thinking depth is the effort parameter. On the Claude API, Claude Sonnet 5.6 runs at `medium` effort when a request doesn't set a value. Thinking effort is one of the things that determine actual latency, along with prompt and output length, so it is the setting to test.